A developer who already pulls events from the Activity Feed of Anthropic's Compliance API holds the credential needed to verify Access Transparency events. That Compliance Access Key, with its `read:compliance_activities` scope, also reads the organization's signed, append-only log of those events. This log, served by the Compliance API and currently in beta, is the Access Transparency transparency log.